**Can I patch `execution_identity` onto an existing agent? My deployment create call on Claude Platform on AWS is being rejected.**

No patch is possible. On Claude Platform on AWS, creating a Managed Agents scheduled deployment (beta) for an agent that lacks `execution_identity` returns a 400 error. That field names the IAM role in your AWS account under which each run creates its session, and it can be set only when the agent is created.

The fix is to create another agent with the role set, outside the Claude Console, which can't set it:

```json
{"type": "aws_role", "role_arn": "arn:aws:iam::123456789012:role/example-role"}
```

Substitute your own role ARN, then create the deployment for the new agent.